**Q: New to Python packaging here. When I upgrade my project to `anthropic` 1.x, is it only the `.py` files that I touch?**

The files that declare and lock your dependencies are part of the job as well. A manifest states which version of the `anthropic` Python SDK you require, and a lockfile records the version that was resolved. Look at the project root for:

- `pyproject.toml`
- `requirements*.txt`
- `setup.py` or `setup.cfg`
- `Pipfile`
- `uv.lock`
- `poetry.lock`

Treat them as in scope whenever any code under them is being upgraded. If nothing declares `anthropic`, as with a bare folder of scripts or a dependency that arrives transitively, don't create a manifest just for this. Update the code and note the install command.